**Firetiger: Observability Work Inside Claude Code**

Observability is the practice of understanding how a running application behaves from the data it emits. That data is called telemetry, and in Firetiger's case it means traces, logs and metrics. Firetiger is a plugin for Claude Code, listed in the Claude plugin marketplace, that supports Firetiger observability workflows and investigations powered by MCP (Model Context Protocol). According to its listing, the plugin connects to Firetiger's MCP-powered platform so that a developer can monitor applications, investigate production issues and query telemetry data without leaving the editor.

A slash command is an instruction typed into Claude Code that begins with a forward slash. The Firetiger plugin supplies six of them, and together they span the observability lifecycle from setup and instrumentation through active monitoring and incident investigation:

```
/firetiger:setup
/firetiger:instrument
/firetiger:create-agent
/firetiger:monitor-deploy
/firetiger:query
/firetiger:investigate
```

The starting point is `/firetiger:setup`, which onboards a project in a single guided flow. It detects the stack automatically, and the listing names Vercel, AWS, GCP and Cloudflare as the platforms it recognizes. The same flow connects integrations, instruments the code with OpenTelemetry (instrumenting means adding what the code needs in order to emit telemetry), and creates a monitoring agent.

Reading the telemetry back is the job of `/firetiger:query`. This command runs SQL against traces, logs and metrics. The listing's sample request is "show me the slowest API calls in the last hour," a question about latency limited to a recent window of time.